**How can I tell which permission policy my toolset ended up with? One of my agents was made in the Bedrock console.**

For Claude Managed Agents on Amazon Bedrock (beta), look at the response you get when creating or updating the agent, and read the toolset's `default_config.permission_policy`. That field shows the policy that governs approval of the toolset's calls. Java and PHP call it `defaultConfig.permissionPolicy`, while C# and Go call it `DefaultConfig.PermissionPolicy`.

Your console-made agent needs checking as well. The Amazon Bedrock console sets values of its own, so don't infer its policy from the usual defaults. Read that agent back and inspect the same field.